**I detect dropped thinking blocks by parsing the diagnosis header in Claude API responses. Is that sufficient?**

No. The diagnosis header for preserved-thinking failures is best-effort and unpublished, so it may not arrive. The contract is the `input_transformations` field in the response body, which is returned when you send the `thinking-binding-controls-2026-08-01` beta. A thinking block dropped without any diagnosis header was still dropped, and a pipeline that reads only the header misses every such case. Build your drop detection on `input_transformations`, and treat the header as extra information when it happens to be there.